**`anthropic_federation_issuers` data source**

`anthropic_federation_issuers` is a data source in the Anthropic Terraform provider, which is in public beta and is installed from the source address `anthropics/anthropic`. The data source lists federation issuers. Its results come back in `items`, a read-only attribute of type Attributes List that holds the issuers returned.

```hcl
data "anthropic_federation_issuers" "example" {}
```